**Avoiding compatibility issues on Apple Silicon Macs during local tests**

To avoid compatibility issues when a GitHub Action workflow is tested locally with Docker on an Apple Silicon Mac, the flag `--container-architecture linux/amd64` is added automatically. The script that adds it is `./test-local.sh`, which contributors use for integration tests of Claude Code Base Action. That action, documented in the `base-action` directory of the anthropics/claude-code-action repository, runs Claude Code within GitHub Actions workflows.